Devon manages an online gardening community and wants an agent to prepare weekly announcements. He does not want it posting or running commands until he has said yes each time.

In Claude Managed Agents, the mechanism is a permission policy called `always_ask`, as described in Anthropic's launch-your-agent skill. To gate commands, Devon applies `always_ask` to the `bash` tool. To gate posting through a connected service, he applies it to the relevant `mcp_toolset`, the set of tools that an MCP server provides. MCP already defaults to ask.

One condition comes with it: the policy needs an interface that surfaces the confirmations, so Devon must have somewhere to see and answer each request. The skill classes this as hardening and records it, with the mechanism, under Next directions, its plan for versions after v0.